**Six tool names and the integration they belong to**

Six tools, named `search`, `fetch`, `fetchUserPersonalityDynamicsPairs`, `renderRelationshipDynamics`, `renderCoachingFocus` and `startCoachingPlan`, are supplied to Claude by one marketplace integration for workplace coaching. Two of the names begin with `fetch` and two begin with `render`. All six belong to Cloverleaf, the integration that turns a team's completed personality and strengths assessments into coaching inside Claude.